**Q: I inherited a Zoom Windows Meeting SDK app that uses `IMeetingSmartSummaryHelper` for meeting summaries. What am I supposed to use nowadays, and how do I get hold of it?**

Switch to `IMeetingAICompanionSmartSummaryHelper`. The partner-built Zoom plugin in Anthropic's knowledge-work-plugins repository includes a singleton hierarchy guide, and its table of deprecated controllers and helpers marks `IMeetingSmartSummaryHelper` as deprecated. The replacement helper is obtained by calling `GetMeetingAICompanionSmartSummaryHelper()`.

The guide gives the full route for AI Smart Summary from the meeting service:

```
IMeetingService → GetMeetingAICompanionController() → GetMeetingAICompanionSmartSummaryHelper()
```

So you first reach the AI Companion controller, then ask it for the Smart Summary helper. If the old code also uses `IMeetingSmartSummaryController`, note that the same table deprecates it too, in favor of `IMeetingAICompanionController`.